**How do I handle refusals for a model that has no fallback models at all?**

*I swapped one route over to Claude Haiku 5.5, left the `fallbacks` list in place, and the Claude API now returns a 400.*

Take `fallbacks` out of that route's requests and move the retry into your own client. Some models have no fallback models, and Claude Haiku 5.5 is one of them. Listing fallback models for such a model under the server-side fallback beta produces an `invalid_request_error`:

```text
'{model}' does not support the `fallbacks` parameter.
```

Choosing different entries won't help, because Claude Haiku 5.5 has no permitted targets to pick from. Once the field is gone, your code is what retries a refused request.